Priya prototypes prompts in Claude Desktop with Claude Fable 5.2, where a flagged question simply gets answered by another model. She ports the same prompts to the Claude API and finds that no replacement answer arrives.

The difference is automatic model switching. In Claude apps it is active by default, enabled the first time a Claude Fable model (5.2, 5.1, or 5) is selected. When a request is blocked and falls back, Claude re-runs it on another Claude model in the same conversation, shows a notice that the model switched, and labels the response with the model that answered.

On the Claude API, switching is not active by default. Priya must opt into and configure fallbacks herself. Until she does, a blocked request returns a 200 response with a stop reason, which her application needs to handle.